**Flashcards: telling the two Google Cloud clients apart**

Each card concerns migrating from Claude Models on Google Cloud (Google managed) to Claude Models on Google Cloud (Anthropic managed).

**Front:** Which offering does this Python call target?

```python
client = AnthropicVertex(project_id=project_id, region=region)
```

**Back:** The Google managed one. With `region = "global"`, it uses the global endpoint.

**Front:** Write the Python replacement.

**Back:**

```python
from anthropic import AnthropicGoogleCloud

client = AnthropicGoogleCloud()
```

**Front:** Why are the parentheses empty?

**Back:** The client reads the project and workspace ID from environment variables, which must be set in advance.

**Front:** The current code uses a regional or multi-region endpoint. What extra step applies?

**Back:** Check which location the Anthropic managed offering uses.

**Front:** A C# file creates `AnthropicVertexClient`, and a Java file uses `VertexBackend`. Name the successors.

**Back:** `AnthropicGoogleCloudClient` in C# and `GoogleCloudBackend` in Java.

**Front:** What did `googlecloud.NewClient()` and `google_cloud::Client` replace?

**Back:** `vertex.WithGoogleAuth()` in Go and `vertex::ClientBuilder` in Rust.

**Front:** Give the PHP and Ruby pairs.

**Back:** PHP goes from `Anthropic\Vertex\Client` to `Anthropic\GoogleCloud\Client`. Ruby goes from `Anthropic::VertexClient` to `Anthropic::GoogleCloudClient`.

**Front:** The client swap is finished. What comes before moving a workload that relies on zero data retention (ZDR)?

**Back:** A review of data retention terms. ZDR held by another Anthropic organization doesn't carry over, a new request goes to the Anthropic account representative, and the arrangement might not apply to every model.